Teams that kept token use low on Claude Opus 5 by switching reasoning off need a different lever on Claude Fable 5.2. That lever is the effort parameter, which governs how deeply the model thinks; a lower level spends fewer tokens. The `max_tokens` value also needs another look, since thinking now draws from the same allowance as the answer. Switching reasoning off is impossible because adaptive thinking is always on. A leftover `thinking: {type: "disabled"}`, valid on Claude Opus 5 up to `high` effort, produces a 400 error at every effort level and must be removed.